**Q: I want to host the commerce-agents shopping agent on Managed Agents. Am I right that `deploy_managed_agent.sh` needs `--live` before it really deploys?**

Yes, adding `--live` is what actually deploys. On the Managed Agents path of Anthropic's commerce-agents repository, a hosted agent works over the same skills and contracts as the other two paths (the Messages API and the Agent SDK) and calls your MCP server. You set it up by giving the script the agent's directory:

```bash
scripts/deploy_managed_agent.sh shopping-agent/managed-agents/shopping-agent
```

For the back-office agent, pass the equivalent path under `merchant-agent/...` instead. The shopping agent's `managed-agents/` directory contains the manifest and the storefront MCP server, and the merchant one contains a manifest, the merchant MCP server and a scheduled digest.